**Q: Cowork definitely has network access for us, yet `code_execution_network_egress_enabled` comes back false. Bug?**

Probably not. In the Compliance API's effective organization settings (`GET /v1/compliance/organizations/{organization_id}/settings`), that Boolean covers chats only. It matches the admin setting "Network access" and reports whether code that Claude runs in chats has network access. Whenever code execution is off for chats, it is false, even if Cowork has network access.

Check `code_execution_enabled` next. It corresponds to the admin setting "Cloud code execution and file creation" and reports whether Claude can run code in the cloud and create files in chats. That setting says nothing about Cowork or Claude Code, which have their own settings.